A Claude Fable 5.2 advisor works with any executor model in Claude Platform's advisor tool, which is in beta. To adopt it and leave the executor untouched, change one field in the advisor tool definition:

```json
"model": "claude-fable-5-2"
```

Claude Fable 5.2 returns its advice in encrypted form. Code that reads the advice text needs a review against the advisor tool's result variants before the switch.